The eligibility list for Enterprise Frontier Safeguards (EFS), used in onboarding customers, reaches a company on Claude Models on Google Cloud (Anthropic managed) or Claude Platform on AWS in either of two ways. The company can download it with the API from a Claude Platform organization that meets two conditions: it is approved to offer EFS, and it has accepted the EFS terms. Alternatively, the Anthropic account team can send the file.